**`settings.json` edits in a running Claude Code session**

A change to `settings.json` takes effect in the Claude Code session that is already running, after a brief file-stability delay, and no restart is needed. This holds even when you create the file, or the project's `.claude/` folder itself, after the session started. One version limit applies: before v2.1.257, Claude Code didn't detect edits in a `.claude/` folder that was created after the session began.